A mismatch between an administrator's configured value and the value that Anthropic's Compliance API reports for a linked organization does not have to be an error. One feature may depend on another, the organization's type may supply a default, a feature-availability rule may apply, or a regulatory restriction (HIPAA is one example) may take effect. The API hands back the state left after these are resolved. That is by design for `GET /v1/compliance/organizations/{org_uuid}/settings`, the effective organization settings endpoint.